A contractor quoting a fixed price for a wedding-venue planning portal is asked to include login with a Claude account and to promise that the integration will need no upkeep. She looks up the feature's status before she agrees.

She can't make that promise. Signing in with Claude is a Beta Service, which means prerelease software. Its endpoints, parameters and behavior can change during the beta, and it might not be suitable for production use. Her quote should leave room for later changes, and the client should weigh the beta status before offering it to couples on the live portal.

The service is provided under the customer's agreement with Anthropic, such as the Commercial Terms of Service (https://www.anthropic.com/legal/commercial-terms), and the Service Specific Terms (https://www.anthropic.com/legal/service-specific-terms).